Back from leave, Chidi opens Claude Code on his office network and expects Claude to script its parallel test runs as before. Instead the session gives the reason `couldn't read your organization's settings or policy`.

The missing feature is Code Mode, an experimental mode in which Claude writes JavaScript that makes several tool calls in one step. The first remedy is simply to start again.

If his Enterprise Admin Console sign-in ended, Chidi signs in again and selects his organization:

```bash
claude auth login
```

Should the reason stay and his network block `api.anthropic.com`, he asks his administrator to allow that host. People on a cloud provider who don't use that sign-in have another option: unset `ANTHROPIC_API_KEY` and run `claude auth logout`, which also removes saved MCP server logins and plugin secrets.